**Q: My search of our Managed Agents repos hit `fdrl_` and `ANTHROPIC_WORK_SECRET`. What are those, and can I skip them since they aren't API keys?**

Keep both in scope, because credentials other than API keys can also fail on the Claude API calls restricted from `limited` sandboxes. `fdrl_` points to a Claude API access token, and `ANTHROPIC_WORK_SECRET` points to a self-hosted worker credential.

The full set of search strings for a Managed Agents (beta) audit:

| Search string | Credential type |
| --- | --- |
| `ANTHROPIC_API_KEY`, `sk-ant-`, `claude_code/routines` | API keys and Claude Code routine tokens |
| `ANTHROPIC_AUTH_TOKEN`, `ANTHROPIC_PROFILE`, `fdrl_` | Claude API access tokens |
| `ANTHROPIC_ENVIRONMENT_KEY`, `ANTHROPIC_WORK_SECRET` | Self-hosted worker credentials |

Don't test any token sent to a `/v1/claude_code/routines/` URL, since a valid request starts a run.